**I hold several patents. Which of them would I be licensing by contributing to Anthropic's Terraform project?**

Only certain claims. Section 3 of the Anthropic Terraform project's Individual Contributor License Agreement (CLA) v2.2 limits the license to patent claims that you can license and that are necessarily infringed by your contribution, either alone or combined with the Work it was submitted to. The Work means the products Anthropic, PBC owns or manages. For those claims, you grant Anthropic and recipients of software it distributes a perpetual, worldwide, non-exclusive, no-charge, royalty-free patent license to make, have made, use, offer to sell, sell, import and otherwise transfer the Work. The license is irrevocable except as stated in section 3.